**The ic-memo Skill: Purpose, Triggers and Structure**

An investment committee (IC) memo is the document a private equity deal team brings to the committee that approves deals. Anthropic's GitHub repository `anthropics/financial-services` includes a skill for drafting one, called `ic-memo`, inside the `valuation-reviewer` agent plugin. The skill pulls due diligence findings, financial analysis and deal terms together into a structured, professional, IC-ready document. The repository's README sets limits on that work: its outputs are drafts for a qualified professional to review, each is staged for human sign-off, and nothing in the repository is investment advice.

The skill is intended for three occasions: preparing for investment committee, writing up a deal, and creating a formal recommendation. Five phrases trigger it: "write IC memo", "investment committee memo", "deal write-up", "prepare IC materials" and "recommendation memo".

Its workflow runs in three steps. Step 1 gathers inputs, Step 2 drafts the memo structure, and Step 3 sets the output format.

Step 2 follows a standard IC memo format of nine sections, numbered with Roman numerals:

I. Executive Summary
II. Company Overview
III. Industry & Market
IV. Financial Analysis
V. Investment Thesis
VI. Deal Terms & Structure
VII. Returns Analysis
VIII. Risk Factors
IX. Recommendation

The order moves from a summary through the business, its market and its financials, then to the case for investing, the terms and the returns, and closes with the risks and the recommendation.